Four questions from a Bedrock administrator lead to a single web page: how to perform the setup, how storage is handled, what to do about keys, and how to work with Safety Cases. The page is https://docs.aws.amazon.com/bedrock/latest/userguide/anthropic-efs-enterprise-data-controls.html, which is AWS's setup guide for Enterprise Frontier Safeguards (EFS) on Amazon Bedrock. EFS is in beta on Bedrock, and customers set it up through AWS instead of the Claude Console.